A JSON array of full workspace ARNs, used as the `aws:SourceArn` value, limits every call on a customer-managed encryption key (CMEK) on Claude Platform on AWS to the workspaces you list, `kms:DescribeKey` included. Put it in both service principal statements of the KMS key policy:

```json
"ArnLike": {
  "aws:SourceArn": [
    "arn:aws:aws-external-anthropic:<REGION>:<AWS_ACCOUNT_ID>:workspace/<WORKSPACE_ID>"
  ]
}
```

Include every workspace that already has the key attached. With the array in place, the `StringEquals` entry for compartment IDs becomes optional.